**Starting each new Slack DM on the newest Opus**

A user who wants every fresh one-to-one conversation with Claude to open on the newest Opus model should pick a family entry and not a fixed version. Such an entry reads **Opus (latest)**, and each family has one placed ahead of the individual versions. These entries appear in Claude Tag's direct message selector on the **Home** tab (Team and Enterprise plans, with model selection enabled), which is limited to models the organization permits.